**The `awk` command for the markdown body**

In Anthropic's `plugin-settings` skill for Claude Code plugins, an `awk` one-liner extracts the markdown body of a `.local.md` settings file. The body is everything after the second `---` line, the one that closes the YAML frontmatter. The command counts marker lines in `i`, skips them, and prints other lines once the count has reached two.

```bash
BODY=$(awk '/^---$/{i++; next} i>=2' "$FILE")
```